"Can it change our tables?" That was the first thing a database administrator at a logistics firm asked when a colleague proposed letting an AI assistant answer questions from their shipment records in ClickHouse Cloud. He wanted analysis, and he did not want rows altered along the way. The ClickHouse connector for Claude runs SQL queries against ClickHouse Cloud data to give analytical answers, and those queries are read-only, meaning that they read data without modifying it. The tool that runs them is `run_select_query`. If the colleague asks Claude how many shipments left each warehouse last month, the query goes through `run_select_query` and the answer comes back in the conversation. The connector's listing in the Claude marketplace describes these as "instant analytical answers".